# How to Run a Pinterest and Reddit Check with Social Ads by OG

Social Ads by OG is a Claude marketplace plugin that works on live ad accounts. Two of its components, `pinterest-ads` and `reddit-ads`, handle Pinterest Ads and Reddit Ads. The routine below is one way to order the capabilities that the plugin's listing names for them.

1. **Look at status on Pinterest.** Ask for ad accounts, campaigns, ad groups, ads and shopping ads, which `pinterest-ads` covers along with their review status.
2. **Look at status on Reddit.** The `reddit-ads` component covers ad accounts, campaigns, ad groups and ads with their status and rejection reasons, so ask why any rejected ad was turned down.
3. **Pull the reports.** Performance reports are available on both platforms. Pinterest adds targeting reports, and Reddit adds change history.
4. **Research demand on Pinterest.** Search trends and keyword volumes belong to the Pinterest component.
5. **Make adjustments on Reddit.** Pausing, budgets and edits are part of `reddit-ads`, and so are posts.
6. **Read the preview.** The plugin shows a preview of account changes first, so check it for each pause, budget change or edit, since the account involved is live.
7. **Expect new campaigns to be paused.** A campaign newly created on Pinterest or Reddit starts paused. Of the plugin's platforms, LinkedIn is the one where new campaigns start as drafts instead.